**Steering the agent count of a Claude Code dynamic workflow**

When Claude writes a dynamic workflow in Claude Code, you can tell it roughly how many agents to aim for. Asking for under 5 agents corresponds to `"small"`, under 10 to `"medium"`, and under 50 to `"large"`. To give no target and let Claude fit the workflow to the task, use `"unrestricted"`. These numbers reach Claude as guidance, and Claude Code doesn't enforce them as a limit. The setting that takes these values is `workflowSizeGuideline`.

```json
{
  "workflowSizeGuideline": "unrestricted"
}
```